A consultant has to confirm that a client's draft report matches its underlying spreadsheets and press clippings. There are many separate statements, each needs judgment, and she wants someone to challenge every conclusion before she signs off.

Her task has the shape that Claude Code dynamic workflows suit: many pieces, real judgment, and a verification step. In a dynamic workflow, Claude writes a script that spawns subagents in parallel or in stages. For fact-checking a report against source documents, it can use parallel verifier and skeptic subagents, combining two patterns called fan-out and adversarial verification.

The same shape shows up in other work she might take on, including document audits, content migrations, research synthesis and triage queues. Dynamic workflows require Claude Code CLI v2.1.154 or later and use meaningfully more tokens than a single-agent session.